**Q: We ran out of one product for part of last June. I assume the inventory planner still uses last June's sales to set this June's seasonal factor, since that's the data we have?**

No. The inventory-planner skill, part of Anthropic's Small Business plugin, instructs Claude to check for a stockout in last year's comparison window before using a seasonal factor. If the item was out of stock last June, the units sold that month understate what customers actually wanted, and a multiplier built from them will under-order this June. In that case the skill's direction is to say so to the owner instead of applying the factor.